An engineering manager whose company is on an Enterprise plan wants to help new hires get started with Claude Code. He runs the onboarding command, expecting an option to share with his team, but in this session the option never appears.

Claude Code 2.1.333 changed when that option shows. On Team and Enterprise plans, `/team-onboarding` now offers team sharing only in a session on the user's claude.ai login. The first thing for the manager to check is how this particular session is signed in. If it is not running on his claude.ai login, team sharing is not offered there. He starts a session on his claude.ai login and runs `/team-onboarding` again to get the team sharing offer.